To read the list of Claude models from inside a Terraform configuration, declare the `anthropic_models` data source of the Anthropic Terraform provider. The models arrive in `items`, an attribute that can be read but not set. No argument is required, since `max_items` and `model_lifecycle` are each optional. The provider is in public beta, and `anthropics/anthropic` is its only official source address.

```hcl
data "anthropic_models" "catalogue" {}

output "models" {
  value = data.anthropic_models.catalogue.items
}
```